Participants who consented on a previously approved consent form raise a question when that form is changed: does new consent need to be obtained from them? A determination on this point has to be made, and every change to the form needs Institutional Review Board (IRB) approval. The two requirements are written into template statement (1) and template statement (2) alike, the alternative wordings for the Statement of Compliance in Anthropic's clinical-trial-protocol skill (anthropics/healthcare).